`/claude-api managed-agents-secure` is read-only: this subcommand of the `claude-api` skill bundled with Claude Code changes nothing. It checks a Claude Managed Agents (beta) agent against the guide "Secure your Managed Agents deployment" and produces a report. The report has three kinds of content: each setting to change along with its recommended value, the questions only you can answer, and what the skill did not read.